Someone new to Beauty Salon CRM by MakeBox may not have GoHighLevel or any CRM yet, or may want to know how to start or connect a location. The Claude plugin depends on a MakeBox account, the plan on that account and a CRM, so questions about these requirements have a dedicated component. It is called account-and-setup.